**On my second request for Claude Code analytics, can I drop the date and send only the cursor?**

Keep both. A follow-up request to the Claude Code Analytics API repeats `starting_at`, which is required, and adds `page`, set to the cursor from the previous response's `next_page` field:

```bash
curl "https://api.anthropic.com/v1/organizations/usage_report/claude_code?starting_at=2025-09-08&page=page_MjAyNS0wNS0xNFQwMDowMDowMFo=" \
  -H "anthropic-version: 2026-10-21" \
  -H "x-api-key: $ANTHROPIC_ADMIN_KEY"
```

The cursor is opaque, meaning it's a token to hand back as received rather than something to parse or build yourself. Cursor-based pagination gives you stable paging through large result sets. `$ANTHROPIC_ADMIN_KEY` holds the Admin API key, as on the first request.